**Whose account runs an SSH remote session?**

An SSH remote session in Claude Desktop on third-party (3P) is a Code session whose Claude Code engine runs on another machine, reached over SSH, while the interface stays on the user's device. The feature requires Claude Desktop 1.40609.0 or later and is off until an administrator allows hosts with `sshHostAllowlist`.

After connecting, Claude Desktop places two things under `~/.claude/remote/` in the SSH user's home directory on the host: a remote server and the Claude Code engine. The remote server starts the engine. On a Linux or macOS host, both run as the SSH user, and neither installing nor starting them needs `sudo`.

The same account covers what the engine launches. Shell commands that the engine starts on a Linux or macOS host start as the SSH user, and so do the MCP servers that it starts there. Every file read, edit, shell command, and git operation happens on the host, in the working directory that the user chose.

Two separate questions follow from this. The first is what the session needs in order to start, and `sudo` isn't part of that. The second is which rights the SSH account holds once the session is running. Because the engine, its commands, and its MCP servers all use that account, administrators should review the SSH user's rights on each host, `sudo` rules included.

The sandbox is a related control. An administrator can check the sandbox status on the remote host, and can refuse sessions on a host that has no working sandbox.